Async tools carry two separate data handling statuses on the Claude Messages API, and the HIPAA one is "not eligible." The feature lets an application answer a slow tool call with a `status: "running"` result and deliver the outcome in a later message. Its other status, zero data retention (ZDR), is eligible, with restrictions for Covered Models and with message threads excluded. That ZDR eligibility has no bearing on HIPAA.